A purchasing agent emails Grace, who prices work for a CNC shop, a paragraph describing a part: material, rough size, a few tolerances. There is no drawing. Her boss wants a firm number sent back today and offers to sign off on it himself.

The quote-build skill in the Claude for Manufacturing plugin calls this path A, text specs only. On path A it produces a ROM, a rough estimate, and never a firm quote. The internal cost-basis sheet marks it ROM. The customer document presents it as a budgetary estimate and says nothing about method. The boss's sign-off does not change this, because an override does not make it firm. The detail for this case is in the skill's `reference/hours-ladder.md`, under *Path A*.